A customer of a 3D-printing service withdraws an order while a helper agent is still checking the uploaded design. The app tries to file the helper away at once, and the attempt doesn't succeed.

In Claude Managed Agents (beta), archiving a session thread works only when the thread is `idle`. A running one takes two steps: send a `user.interrupt` event that names it, then archive. In Python:

```python
client.beta.sessions.events.send(
    session.id,
    events=[{"type": "user.interrupt", "session_thread_id": thread.id}],
)
archived = client.beta.sessions.threads.archive(thread.id, session_id=session.id)
print(archived.status, archived.archived_at)
```

Leaving out `session_thread_id` interrupts every non-archived thread, the primary included. An interrupted child doesn't send the primary thread's agent its end-of-turn report. The recipe doesn't apply to a workflow run's threads: an interrupt naming one stops nothing, and the server archives them itself.